Fewer unnecessary dependencies is the payoff of how the Anthropic Java SDK is packaged. The SDK ships as three artifacts so that a developer who replaces the default HTTP client doesn't have to pull in dependencies that the project won't need. OkHttp is a dependency of `anthropic-java-client-okhttp`, and `anthropic-java` depends on that artifact plus the core. The types that work with any HTTP client, namely `AnthropicClient`, `AnthropicClientAsync` and their implementation classes, are exposed by `anthropic-java-core`.